Omar runs the technical side of a small training business. He wants each live Zoom workshop saved as a file with picture and sound, produced by his own server and placed in his own storage.

The recording bot architecture in the Zoom plugin's `meeting-sdk/linux` skill fits this goal. Using the Zoom Meeting SDK for Linux, the bot joins the meeting, calls `StartRawRecording`, and subscribes to both audio and video. It writes the video as YUV data and the audio as PCM data, merges the two with FFmpeg, and uploads the result to storage.

The skill says raw recording suits cases where the bot must own the PCM/YUV media. If Omar wanted Zoom-managed MP4, M4A or transcript files after the meeting, it points to cloud recording with webhooks. Scenario 2 in `concepts/high-level-scenarios.md` covers the recording bot.